**Worked example: from a Q4 report to meeting preparation in Claude.ai**

A sales director has asked Claude in Claude.ai for a Q4 report built from HubSpot data. Claude returns a downloadable, editable document with an executive summary, tables of key metrics with visual indicators, a breakdown of each segment, trend analysis and recommendations to act on. In this illustration, revenue is $2.8M (up 18% from Q3), Enterprise accounts for 62% of it, and the SMB win rate has fallen from 24% to 19%. The director continues the conversation with three follow-ups.

**1. Looking closer at one segment.** Enterprise has the momentum, so the director asks for a separate, detailed analysis document:

> Take the Enterprise segment data and create a detailed analysis document. Break down performance by rep, identify which industries or company sizes are converting best, and analyze deal characteristics for our highest-value wins.

**2. Adding an outside comparison.** HubSpot holds the company's own numbers. To see them against current market intelligence, the director enables Research and writes:

> Pull my metrics, then research industry benchmarks for SaaS companies our size. How do we compare on win rate and sales cycle?

**3. Rehearsing.** Before the executive meeting, the director checks that the analysis has sunk in by having Claude take a manager's role:

> Quiz me on the findings from this report like your manager. In addition to just the numbers, test me with questions about trends, what's driving them, and why it matters.